**Archiving versus deleting a Managed Agents session in Python**

Managed Agents sessions can be either archived or deleted from the Anthropic Python SDK's beta namespace, and the two operations differ in verb, path and result. Archiving is a POST to `/v1/sessions/{session_id}/archive` that hands back a regular `BetaManagedAgentsSession`; the call is `client.beta.sessions.archive`. Deletion uses the DELETE verb on `/v1/sessions/{session_id}` and yields a dedicated type, `BetaManagedAgentsDeletedSession`; the call is `client.beta.sessions.delete`.

```python
# client: Anthropic Python SDK client
session = client.beta.sessions.archive(session_id_to_archive)
result = client.beta.sessions.delete(session_id_to_delete)
```